**Finding archived sessions and arranging the list in Claude Desktop**

To locate a session you archived in the current layout of the Claude Desktop Code tab, go to **View all** and look in its **Archived** tab. When that tab is missing, the **Active** menu offers **Archived** as a choice. Rearranging the sidebar's session list starts with moving the pointer over one of the list's headings, which reveals the icon to click: **Group and sort**.